**Writing my first Claude Managed Agents integration. Which request goes first, and where do `model`, `system` and `tools` belong?**

The first request is always `POST /v1/agents`. Every Claude Managed Agents flow begins there because a session, the stateful interaction with the agent, refers to an already created agent by its ID. Without that ID there is nothing for the session to reference. The `model`, `system` and `tools` fields are set on the agent object in that first call. They are not completely fixed afterward: a session can override them, but the override applies to that session only. If one experiment needs a different system prompt, for instance, you can override `system` for that single session, and you still need the agent to exist first.